**Code review: a `relevance` block for a Claude Code marketplace plugin**

This change adds a `relevance` block, which tells Claude Code when to suggest installing a plugin, to an entry in `marketplace.json`:

```json
"relevance": {
  "topic": "Terraform modules, providers, state files and our shared infrastructure conventions",
  "audience": "platform",
  "signals": {
    "cli": ["terraform plan"],
    "hosts": ["https://registry.terraform.io/"]
  }
}
```

**Blocking: `topic` is too long.** The maximum is 64 characters. A recognized field that goes over its limit invalidates the whole plugin entry, and users can't install the plugin from the marketplace until the value is fixed. Running `claude plugin validate` reports the same limits, so run it before publishing. The string also has to read well inside the spinner tip's "Working with *topic*?", and `Terraform` does. Dropping the field is allowed too; the default is the plugin name with each hyphen segment capitalized.

**`cli` holds command names.** Entries are compared exactly with the command names from shell commands Claude has run this session, so write `terraform`. The field takes up to 10 entries of 64 characters each.

**`hosts` needs a bare hostname.** The signal looks at `http://` and `https://` URLs in Bash commands, but the entry itself must be a lowercase hostname with no scheme, port or path. Matching is exact and case-insensitive, with room for 20 entries of 128 characters each.

**`audience` does nothing.** Unknown fields under `relevance` and `relevance.signals` are ignored at load time. That rule is why older clients still load a marketplace using fields they don't recognize.

Suggested version:

```json
"relevance": {
  "topic": "Terraform",
  "signals": {
    "cli": ["terraform"],
    "hosts": ["registry.terraform.io"]
  }
}
```